An outdoor-gear shop owner who codes on weekends wonders how an AI could look up park information from outside services without being handed the access keys, and then get a second opinion on its own itinerary. The road trip planner quickstart in anthropics/claude-quickstarts does both on Claude Managed Agents. Its planner agent calls the National Park Service API and the Windy API with keys it never holds. The keys sit in a vault as credentials, and each credential's `injection_location` sets where the key goes: the National Park Service wants it in a request header, while Windy wants it inside the JSON body. Once the planner has a draft, it hands it to a second agent for a quick critique. That second agent is an Opus reviewer, running as a session thread.